**`instructions`: purpose and length limit**

The `instructions` setting of the Claude Tag API holds standing guidance that Claude reads in every session. It accepts text of at most 8,192 characters, counted after leading and trailing white space is trimmed.

```json
{"settings": {"instructions": "Keep answers short."}}
```

A Bundle's instructions, labeled **Instructions** in claude.ai, are a different thing and are separate from the Claude Tag settings. The Claude Tag API is in beta and available to Claude Enterprise organizations only.